Before marking a Claude project with a work-order reference, a landscaping company's script first "registers" the reference as an allowed choice. That step works for the season label and fails for this one, so the project never gets marked.

In Claude Platform's Admin API for project tags (in beta, header `ce-project-tags-2026-10-09`), tag keys come in two kinds: those that take only values on a list, and those that take any value. The work-order key is the second kind. For such a key, both listing its values and adding to them fail with a `400` error, and `error.details.error_code` is `tag_key_not_list`.

The script should skip the registration step for this key and set the value on the project directly, since no prior adding is needed.